**Scope of the platform features table**

The platform features table, one of the Claude API feature eligibility tables, collects features that relate to both the Messages API and Claude Managed Agents, though some of them are available in only one of the two. Its ratings for zero data retention (ZDR) and HIPAA readiness describe the Messages API only. Managed Agents doesn't inherit them: no feature there is eligible for legacy ZDR or HIPAA readiness, except self-hosted Managed Agents under legacy ZDR.